**Built-in Microsoft 365 connector: default approvals by version**

The built-in Microsoft 365 connector (`microsoft365`), an MCP server bundled in Claude Desktop on third-party (3P) deployments, prompts less in newer app versions when no `toolPolicy` is set. In Claude Desktop 20.3155.0 or later, Claude uses the connector's read-only tools in the Claude tab without asking the user. In Claude Desktop 20.12914.0 or later, approvals for most of its write tools can last longer.